**Reading tracked time from Gusto**

Whether Gusto returns `shifts`, `timesheets` or neither for a period depends on how the company tracks time, and one field tells which. A `source` of `native` goes with `shifts`, `third_party` goes with `timesheets`, and `none` means both are absent, so Anthropic's small-business plugin has Claude check that field first. Its notes flag two results that can look odd: null clock times for a contractor whose times no admin entered, and third-party records alone for a company using both kinds. The tool, called with the period's start and end dates, is `list_time_records`.